Luis keeps keyboard reminders as simple strings in his Claude Code user settings and reshuffles them whenever he adds a new one. He wants each reminder to keep track of when it last appeared, and to stay away for a few sessions afterward.

Plain strings in `spinnerTipsOverride.tips` cannot do that. Claude Code reads each one as a tip with the default cooldown and priority (both `0`) and an id based on its position, so reordering the list resets its show history.

Giving a tip an `id` fixes this, because Claude Code keys the history on that id and the cooldown survives edits. Tip objects require v2.1.247 or later and are not read from project or local settings.

```json
{
  "spinnerTipsOverride": {
    "tips": [
      {
        "id": "shell-prefix",
        "text": "Start a line with ! to run a shell command",
        "cooldownSessions": 3
      }
    ]
  }
}
```